An instructor who usually teaches in a classroom is writing a notebook on building with Claude, and he wants readers to know what they were promised and to see at the end that it was delivered. The cookbook-audit style guide in the anthropics/claude-cookbooks repository has a rule for this. It tells authors to list two kinds of goals upfront, Terminal Learning Objectives (TLOs) and Enabling Learning Objectives (ELOs), and then to map them back in the conclusion. The guide gives its reason in one sentence: "This creates a learning contract with the user." In practice, the instructor writes his TLOs and ELOs into the notebook's introduction. When he reaches the conclusion, he returns to those same objectives and ties what the notebook covered back to them.